Confirming that a reviewer worked from complete and accurate data is a required step when a manual control depends on system-generated information. The tester examines the manual part (the review, the approval and the follow-up on exceptions) and also tests the underlying report or data for completeness and accuracy. Anthropic's audit-support skill, in the finance plugin of the knowledge-work-plugins repository, sets this approach for IT-dependent manual controls and calls the second part IPE testing, for Information Produced by the Entity.